The trigger check in threshold compaction (Claude Messages API beta `compact-2026-01-12`) compares input tokens with the configured threshold to decide whether older context gets summarized. When server tools such as web search are in use, this check runs at the start of each sampling iteration. A single request might therefore compact several times. How likely that is depends on the trigger threshold and on the amount of output generated.